Saturday has four youth-football matches without referees, and the league's agent tries to assign all four at once. The app stores just the latest request in a variable, so the coordinator's click answers one and three stay pending.

Claude Managed Agents (beta, TypeScript SDK) expects one response for every tool-use event that carries `evaluated_permission === 'ask'`, the marker of a call awaiting a decision. Four such events need four `user.tool_confirmation` events, each naming its own request through `tool_use_id: event.id`. The fix is to keep every asking event in a list, called `pending` here:

```ts
for (const event of pending) {
  await client.beta.sessions.events.send(session.id, {
    events: [{
      type: 'user.tool_confirmation',
      tool_use_id: event.id,
      result: (await approve(event)) ? 'allow' : 'deny',
    }],
  })
}
```

`approve()` is the app's own function that asks the coordinator, who can accept some assignments and refuse others.